This `Metric` entry belongs in the `metrics` array of a hillclimb/v2 `state.json`, the file an adapter writes and the renderer turns into `report.html`. It defines a criterion named `errors`, scored from 0 to 5, where a smaller score is the good outcome.

```json
{ "id": "errors", "kind": "float", "scale": 5, "better": "lower" }
```

Both optional fields are needed here. A `"float"` metric gets an upper bound of 10 unless `scale` says otherwise, and `better` falls back to `"higher"`, which is the wrong direction for this score.